A data engineer leaves Claude Code running long cleanup jobs and answers its permission prompts from a chat app. An intern asks to be added to the chat so he can ask Claude about progress, and it seems like a harmless favor.

Her chat bridge is a Claude Code channel, a research preview feature that pushes messages into a running session. A channel can declare permission relay, a capability that forwards Claude Code's permission prompts so they can be approved or denied remotely. When a channel declares it, the channel's sender allowlist gates that relay as well as ordinary messages. Anyone able to reply through the channel can approve or deny tool use in her session. Adding the intern would therefore give him authority over her tool approvals, so she should allowlist him only if she trusts him with those decisions.